**Running diligence when an admin hasn't made the plugin available**

A lawyer whose admin manages plugins can still run data room diligence in Claude Cowork before any plugin is available, since an ordinary diligence prompt does the job by itself. What the optional step adds is a starting point: ready-made M&A skills that go through the data room, extract provisions relevant to a change of control, and tie each finding to its source document with a citation. Those skills belong to the Corporate Legal plugin.